Rewording the `system` prompt halfway through a conversation, altering `tools`, or touching any earlier message changes what sits in front of the thinking blocks (reasoning content) the model already returned. Send those blocks back to Claude Fable 5.2 or Claude Mythos 5.2 after such an edit and the Claude API answers with status 400, saying `The block is bound to a different conversation`. The mechanism that catches the change is called the prefix check.